# Help desk reply: "My new key can't find the webhooks API"

**Question from a teammate:** I switched credentials this morning, and now `GET /v1/organizations/webhooks` answers `404`. If my access were wrong, wouldn't I see a `403`?

**Reply:** Not always. Organization webhooks, the Claude API beta for receiving events about your organization, treat two access problems differently:

- An account whose role is missing the permission that the request needs gets a `403`, and the error names that permission.
- A credential of a kind that these requests don't accept gets a `404`. A request without the beta header gets exactly the same status.

The accepted credentials are an Admin API key, an access token with the `org:admin` scope, and a personal or service account key scoped to the organization. Compare your new credential with that list first.

If it qualifies, four other causes of a `404` remain:

1. `anthropic-beta: webhooks-2026-10-07` is absent. The SDK and the CLI add it, so suspect this one in hand-written HTTP calls.
2. Anthropic hasn't turned the feature on for the organization.
3. HIPAA readiness is enabled, which rules out organization webhooks.
4. The `webhook_endpoint_id` in the path belongs to none of the organization's endpoints. Your list request carries no ID, so you can skip this one.

Running the list through the Python SDK, with an Admin API key in `ANTHROPIC_API_KEY`, removes the header and the credential kind from the picture:

```python
client = anthropic.Anthropic()

endpoints = client.beta.organization.webhooks.list()

for endpoint in endpoints:
    print(f"{endpoint.id}: {endpoint.url} ({endpoint.state})")
```

A `404` from this call leaves causes 2 and 3. For cause 2, the Anthropic account team handles access requests.